Computer use, the feature that lets Claude open apps, click, type and see the screen, is macOS only in the Claude Code CLI. The CLI's built-in `computer-use` MCP server therefore doesn't appear in `/mcp` on a Windows machine. The Desktop app supports computer use on both macOS and Windows, which makes it the right choice for anyone on Windows.